Scratch files that a podcast show-notes agent created in its cloud sandbox keep turning up on the developer's laptop as well. She had registered everything she could with the TypeScript helper that executes tool calls locally.

That helper is the session tool runner in the Claude Managed Agents SDKs for Python, TypeScript and Go. It is meant for custom tools, the ones that your application runs. Give it every custom tool that this client answers, such as her episode lookup and her publishing function.

The mistake was also handing it the agent toolset (`agent_toolset_20260401`), the prebuilt group that includes `bash`, `read`, `write` and `edit`. On a `cloud` environment, Anthropic already runs those tools on the session's container. If the runner has them too, the sandbox's commands also run on your machine. On a cloud environment, the agent toolset must never be given to the runner.